For a reader to watch a reply from Claude grow on screen, each fragment of text has to be printed and pushed out right away. With the Claude API Rust SDK that takes two statements per text delta (one streamed fragment) and one import. The statements are `print!("{text}")` followed by `std::io::stdout().flush()?`, and the import is `std::io::Write`.

```rust
use std::io::Write;

if let Some(text) = event.text_delta() {
    print!("{text}");
    std::io::stdout().flush()?;
}
```

This block belongs inside the `while let Some(event) = stream.try_next().await?` loop that reads the stream's events.